**Retirement date: when Managed Agents changes are due**

The retirement date of a Claude model, published on the Model deprecations page, is the point before which Claude Managed Agents (beta) resources must be moved off that model. The service doesn't switch agents to a newer model for you. Before the date, update agents that use the model as their own or as their advisor (a second model that the agent consults), update agents that list them, move scheduled deployments, and replace existing sessions with new ones.